# `--debug` compared with `--format raw` and `--raw-output` in the `ant` CLI

Three global options of `ant`, the Claude API command-line client, sound as if they expose low-level data. They serve different needs.

| Option | What it does |
| --- | --- |
| `--raw-output` (`-r`) | Removes the JSON quotes from string results, like `jq -r` |
| `--format raw` | Prints the raw JSON bytes of the response body, without auto-paginating |
| `--debug` | Prints the exact HTTP request and response to stderr, with API keys redacted |

**To put an ID into a shell variable,** pair `--raw-output` with `--transform`, the flag that selects part of the response with a GJSON path.

**To see a list endpoint's pagination envelope,** choose `--format raw`. On list endpoints it applies `--transform` to the envelope rather than to each item.

**To see what the CLI sent,** choose `--debug`. The other two options shape how the response is printed, whereas the debug trace covers both directions of the exchange. It shows request headers, request body, response headers and response body. It can be added to any command. The standard example places it immediately after the program name, before the resource `beta:agents` (a beta resource) and the action `list`:

```bash
ant --debug beta:agents list
```

The destination of the trace matters when you redirect. Because it travels on stderr, a plain `>` does not catch it. Each stream can go to its own file:

```bash
ant --debug --format raw beta:agents list > page.json 2> http.log
```

After this runs, `page.json` holds the raw response body. The HTTP trace is in `http.log`, with the API key redacted.